During a design review, security engineer Adaeze reads a colleague's claim that "a valid token means Claude itself made the call." The company runs Claude Code sessions in a self-hosted environment, a public beta on Team and Enterprise plans, and she wants to know how far that statement holds.

A valid `CLAUDE_CODE_SESSION_ACCESS_TOKEN`, the signed JWT each session receives, proves that Anthropic issued it for a specific session in a specific environment. It also shows how the session was created: by a user in the organization, or by the organization's service identity, which is how Claude Tag channel sessions start.

The colleague's claim goes too far. The token doesn't prove which process on the runner host presents it. It lives in an environment variable inside the session, so any code Claude runs, and any tool or MCP server the session starts, can read it and send it.